# The skill catalog in an Agent Skills client

An agent that supports the Agent Skills standard loads skill content in stages, a strategy called progressive disclosure. The first tier is the catalog, a compact list shown to the model at session start so that it knows which skills exist without reading their instructions.

Every discovered skill gets one entry holding its `name` and `description`, plus an optional `location`, the path to the skill's `SKILL.md` file. No particular format is required. XML, JSON and a bulleted list all work, so developers can use whichever suits their stack. In XML, each skill is one `<skill>` element:

```xml
<available_skills>
  <skill>
    <name>pdf-processing</name>
    <description>Extract PDF text, fill forms, merge files. Use when handling PDFs.</description>
    <location>/home/user/.agents/skills/pdf-processing/SKILL.md</location>
  </skill>
</available_skills>
```

The `location` field does two jobs. It makes file-read activation possible, because it is the path that the model passes to its file-reading tool to load the skill. It also supplies a base path for relative references inside the skill body: a mention of `scripts/evaluate.py` needs a directory to be resolved against.

The field is optional under one condition. If the agent has a dedicated activation tool, meaning a tool that loads a skill by name, and that tool's result states the skill directory path, the catalog can leave `location` out. In every other case the catalog should include it.

An entry costs roughly 50-100 tokens, so the catalog stays small even when dozens of skills are installed.